`cost-optimize` is the claude-api skill's workflow for cutting Claude API spend per completed task. It is invoked like this:

```
/claude-api cost-optimize
```

Its steps are executed in order. Step 0 establishes the scope, the quality bar and the baseline. Step 4 closes the run with two deliverables, the cost profile and the changes. Along the way the workflow examines request shape, caching, loop structure, output, batching, effort and model.